**Incident review: story generation returned 400 after a model change**

*Summary.* A TypeScript service built on the Claude API stopped producing output after its model was switched to `claude-opus-5-6`. Every request came back with a 400 error. A first fix restored answers but left the reasoning panel empty.

*Cause of the outage.* The service had been written for an older Claude model and still sent a thinking budget, in the form `thinking: {type: "enabled", budget_tokens: N}`. That form is right for older models, but Claude Opus 5.6 rejects `budget_tokens` with a 400. Claude Sonnet 5.6 and Claude Opus 5.5 reject it too. An engineer then tried turning thinking off, and `disabled` also returned a 400, because these three models accept adaptive thinking and no other setting.

*First fix.* The team deleted the `thinking` field. This is valid, since Opus 5+ and Sonnet 5+ models use adaptive thinking when the field is absent. Sending `thinking: {type: "adaptive"}` would have worked equally well.

*Follow-on defect.* Answers streamed again, but the panel that shows the model's reasoning stayed blank. On Fable 5/5.1/5.2, Mythos 5/5.1/5.2, Opus 4.7+ and Sonnet 5+, the thinking display defaults to omitted, so thinking text is empty. Summaries have to be requested.

*Second fix.* The request now carries:

```typescript
thinking: { type: "adaptive", display: "summarized" },
```

The panel's handler was checked against the event shape. Thinking arrives in `content_block_delta` events with a delta type of `"thinking_delta"`, and its content is in `event.delta.thinking`, a different field from the `event.delta.text` used for answers.

*Expected behavior going forward.* On Claude Opus 5.6 and Claude Sonnet 5.6, a summary is delivered only once its thinking block finishes, so an empty panel while a block is still open is normal.